Null values for `model`, `product` or `speed` in every row of the legacy Claude Enterprise usage report are expected when the request did not group by those dimensions. The same holds for `context_window`, `inference_geo`, `rbac_group_id`, `slack_channel_id`, `claude_tag_category` and `claude_tag_user_id`. To get a value such as `fast` or `standard` for `speed`, name that dimension in the `group_by[]` query parameter, for example `group_by[]=speed`. The parameter belongs to the Claude API's `GET /v1/organizations/analytics/usage_report`, which requires a Claude Enterprise plan and an API key with `read:analytics`.